**`evaluated_permission` and client-run tool calls**

`evaluated_permission` decides whether a client may run a tool call right away in a Managed Agents session (beta, Claude API) on a `self_hosted` environment, where the client executes agent-toolset tools. A call, announced by an `agent.tool_use` event, should be run only if its `evaluated_permission` is `allow`. With any other value, the client holds off until a `user.tool_confirmation` event allows the call. The result is then reported with `user.tool_result`.